**Quality guidelines: the attributes they cover**

Quality guidelines in a prompt for Claude list the qualities that the output should have. Claude Academy's Claude with Amazon Bedrock course names three kinds of attribute that they can control, each shown with a short story about a hidden talent:

- Length constraints: "keep under 1,000 words"
- Structural requirements: "include a clear action that reveals the character's talent"
- Content specifications: "include at least one supporting character"